**Q: Which JSON Schema version do MCP tools assume? My existing schemas are draft-07.**

They assume JSON Schema 2020-12 unless told otherwise. In the Model Context Protocol (MCP) 2026-07-28 schema, both `inputSchema` and `outputSchema` on a `Tool` use 2020-12 when no `$schema` is given, so an unlabeled draft-07 schema is read as 2020-12. To use a different dialect, declare it explicitly. This `inputSchema` states that it is draft-07:

```json
"inputSchema": {
  "$schema": "http://json-schema.org/draft-07/schema#",
  "type": "object",
  "properties": {
    "a": { "type": "number" },
    "b": { "type": "number" }
  },
  "required": ["a", "b"]
}
```

The root `type: "object"` is still required for an input schema, whichever dialect it declares.